A newsletter editor at a cycling club prefers to lay out her drafts visually in the browser, but she wants her AI agent to see the draft she is working on instead of a pasted copy.

The Resend connector, listed in the Claude marketplace, can connect to the visual editor in the Resend dashboard and disconnect from it. Two tools handle this:

```
connect-to-editor
disconnect-from-editor
```

The connector can read a draft's content while collaborating on broadcasts, which are Resend's email campaigns, and on templates. The editor opens her newsletter draft in the Resend dashboard and asks the agent to connect to the editor and read the draft. When the session is over, she asks it to disconnect.